**Q: My skill uses a logo and a PowerPoint template in what it produces. I assume those go in `assets/` because Claude doesn't need them in context. Do I have that right?**

You do. The skill-creator guide in Anthropic's plugin-dev plugin defines `assets/` as the directory for files not intended to be loaded into context but used within the output Claude produces. Its examples include `assets/logo.png` for brand assets, `assets/slides.pptx` for PowerPoint templates, `assets/frontend-template/` for HTML/React boilerplate and `assets/font.ttf` for typography.

Use cases cover templates, images, icons, boilerplate code, fonts and sample documents that get copied or modified. The guide names two benefits: output resources are separated from documentation, and Claude can use the files without loading them into context.